# Decision guide: which way to trim an agent's context on the Claude API

A long-running agent accumulates tool results, and there are three ways to keep its history in check. Two run on the server through the beta `context_management.edits` array, and the third runs in your own code.

**Is the bulky content stale?** Choose context editing. It drops content that has served its purpose, such as a historical ledger the agent has finished consulting. Its tool use clearing edit leaves a short placeholder where the result was.

**Is the content still relevant, but too large to keep verbatim?** Choose compaction (`compact_20260112`), which compresses a conversation that has grown too long by summarizing older turns. Check the scale of your loop first. The trigger defaults to 150K input tokens and has a 50K floor, so server-side compaction pays off mostly in long-horizon work like deep research or computer use.

**Do you need to decide exactly what survives and when?** Choose a client-side rolling buffer, in which your code rewrites the message array before sending it. Context editing exchanges an entire tool result for a generic placeholder. Your code can do three things that are more precise:

- It can reduce a bulky result to a one-line extract.
- It can skip small results and leave them as they are.
- It can schedule the prune so that a cached prompt prefix is protected.

**Does your model run a preserved thinking check?** If so, reconsider the client-side option. On those Claude models, shrinking an earlier tool result is an edit to history, and all thinking blocks that follow it become invalid. The API can then reject the next request. Either rely on context editing or compaction, or remove the affected thinking blocks as part of the prune.